**Describing a delegated task in Claude Code**

When Claude hands work to a new agent, the call states the job in full under `prompt` and summarizes it in 3-5 words under `description`. It may also pick a kind of specialized agent (`subagent_type`), label the spawned agent (`name`), pass a boolean for background running (`run_in_background`), and isolate the agent's changes by setting `isolation` to `"worktree"` or `"remote"`.

```python
{
    "description": "Fix failing unit tests",
    "prompt": "Find the failing unit tests and fix them",
    "isolation": "worktree",
}
```

In Python Agent SDK messages, this structure is the input of Claude Code's built-in `Agent` tool.